**Q: Testing a Claude skill: what should it cover?**

Three areas, according to Anthropic's Complete Guide to Building Skills for Claude, which bases the list on early experience and describes it as what effective skills testing typically includes. Triggering tests make sure the skill loads at the right times. Functional tests verify that the skill produces correct outputs. Performance comparison sets out to prove that the skill improves results against a baseline, meaning the same work done without the skill. Together they ask whether the skill loads when it should, whether it does the job correctly, and whether it beats having no skill.